"Where do I say which cloud this thing runs in?" asks Tobias, a platform engineer preparing document search for a Claude-powered assistant. He has a Pinecone client working but sees nowhere on it to pick a provider or location.

That choice belongs to an index specification, a separate object that defines the cloud provider and region where a Pinecone index (the store of searchable vectors) is deployed. The Claude Cookbook tutorial "Claude RAG agents with LangChain v1", published March 14, 2024 and written in Python against `pinecone-client==3.1.0`, uses `ServerlessSpec` with AWS and `us-west-2`:

```python
from pinecone import ServerlessSpec

spec = ServerlessSpec(cloud="aws", region="us-west-2")
```

Tobias creates `spec` before the index exists. He then passes it as `spec=spec` to `pc.create_index`, where `pc` is the `Pinecone` client, alongside the index name, dimension and metric. Pinecone publishes a list of its available providers and regions.